**Optional fields shared across custom, bash and code execution tools**

The strings `"direct"`, `"code_execution_20250825"`, `"code_execution_20260120"` and `"code_execution_20260521"` are the possible entries of one optional array on Claude Messages API tool definitions, and that array is `allowed_callers`:

```json
"allowed_callers": ["direct", "code_execution_20260120"]
```

You can put it on a custom tool, on the bash tool or on a code execution tool, and each of those can carry `cache_control` as well. For supplying example inputs as an array of objects, custom tools and the bash tool have the optional `input_examples` field.